**Four tools of the Tines 3B connector**

The Tines 3B connector for Claude lists these names among its tools in the Claude marketplace:

```
create_workflow
edit_file
bash
commit_changes
```

The connector lets Claude work directly in a user's Tines 3B tenant. Its listing describes the building capability as creating a workflow, authoring and editing steps, running code in a sandbox to test them, checkpointing changes, and publishing live.